Every Monday, a customer support lead at a bike retailer has hundreds of short complaints to summarize and sort into categories. Speed and cost matter more to him than deep reasoning.

Anthropic describes Claude Haiku 5.5 as its fastest and least expensive model, built for quick lookups and high-volume work like writing summaries and sorting data, which matches his job. Haiku 5.5 is also the first Haiku model with effort controls, settings under which higher levels think longer. If a batch comes back too rough, he can ask for a more careful pass before switching to a larger model.

Anthropic adds a limit: Haiku 5.5 is best suited to short, narrowly scoped tasks. When he wants a longer analysis of why complaints rose over a quarter, Anthropic's advice is to switch to Claude Opus 5.5.